**Three-step check for an incorrect Claude image interpretation**

The three-step check for Claude vision applies when a model such as Claude Opus 5.6 seems to misread an image.

1. Make sure the image is clear, of high quality, and oriented correctly.
2. Apply prompt engineering techniques to improve the result.
3. If the problem remains, flag the output using thumbs up/down in claude.ai, or reach the support team at https://support.claude.com/.